`pnpm build` has to be run before any example in the anthropic-sdk-typescript repository is run. The examples for the Anthropic SDK for TypeScript import the package by name, and that name resolves to the built output, which the build step produces. CONTRIBUTING.md puts the reason in a comment above the command:

```sh
# the example imports the package by name, which resolves to the built output, so build first
$ pnpm build
```